Half price on all token usage comes with a wait that is usually under an hour and can stretch to a full day. A publisher generating summaries for an archive of old articles can accept that delay, while a chat window with a person waiting cannot. For the archive job, the fitting Claude feature is the Message Batches API, which takes Messages API requests at `POST /v1/messages/batches` and processes them asynchronously, with 24 hours as the upper bound.